**Claude Opus 4.1 to Claude Opus 5.6: two specific differences**

Claude Opus 4.1 code meets two changes on Claude Opus 5.6 that are particular to that starting model.

1. **Earlier thinking:** Claude Opus 4.1 strips thinking blocks from earlier turns. On Claude Opus 5.6 they stay in context and count as input tokens.
2. **String parameters:** In tool calls, strings keep their leading and trailing newlines on Claude Opus 5.6. Check any tool that matches strings exactly.